A designer on a marketing team would like the weekly team note to have bullet lists, bold headings and a table. She asks whether the layout can be changed.

Under the 3P updates guide ("Progress, Plans, Problems") in the internal-comms skill of Anthropic's anthropics/skills repository, it cannot. The guide tells Claude the format is always the same and says, "Never use any formatting other than this." The template is:

```
[pick an emoji] [Team Name] (Dates Covered, usually a week)
Progress: [1-3 sentences of content]
Plans: [1-3 sentences of content]
Problems: [1-3 sentences of content]
```

A header line carries an emoji, the team name and the dates in parentheses, and three labeled lines follow. The emoji itself is left to choice: the guide asks for one that is fun and captures the vibe of the team and the update.